Google Cloud Support, found at cloud.google.com/support, is the contact for three kinds of question about Claude Models on Google Cloud (Anthropic managed): the Google Cloud account, access, and billing. In this offering Anthropic runs the Claude API, while Google Cloud handles access and billing for the project that calls it. Issues with Claude itself fall outside this channel and go to Anthropic Support.